A retail chain's infrastructure team already routes its model requests through a central proxy. The engineer assigned to roll out Claude in Excel asks how much new cloud setup to budget time for.

On the `gateway` path of the Claude Office add-in's direct cloud setup, run through `/claude-for-msft-365-install:setup`, no provisioning is needed. This path is for organizations that run an LLM gateway such as LiteLLM, Portkey or Kong. The add-in calls the gateway, and the gateway forwards to whatever sits behind it.

The add-in's `manifest.xml` needs one key, with a second in one case:

- `gateway_url` holds the gateway's URL.
- `gateway_api_format` is added if the gateway does not use `/v1/messages`.

The engineer's preparation is to find the gateway URL and check which API format the gateway uses.